**Tana in the Claude Marketplace**

Tana has a listing in the Claude marketplace on claude.com, at claude.com/marketplace/plugins/tana. The listing carries the tagline "Your meetings, decisions, and docs as Claude context" and an "Add to Claude" link. In the listing's own description, Tana "turns meetings into shipped work and structured knowledge."

The connection works in two directions. The first runs from Tana into Claude. Once a user has connected Tana, four kinds of material held there can serve as context, meaning information that Claude draws on while it responds: meeting transcripts, decisions, typed documents and action items. The listing calls this material "fuel for any Claude conversation."

The second direction runs from Claude back into Tana. A team's Tana content forms what the listing calls a knowledge graph, a connected store of the team's items. A connected user can add new items to that graph while staying inside Claude, with no need to switch to Tana to record them.

Tana's listing sums up the result in one sentence: "Everything stays connected, searchable, and ready for the next conversation, whether human or AI." The closing phrase names two audiences for the stored knowledge, since the next conversation that uses it may be among people or may be with an AI.